**Security review question: can someone override my repository's Claude Approvals rules without touching my repository?**

Yes. Two groups of GitHub users can do it through the organization's configuration. The first is anyone who can create a repository named `claude-config` in your GitHub organization. The second is anyone who can push to the default branch of your config repository, the repository that sets the organization's rules. Either can set the organization's Claude Approvals rules, or bypass your repository's rules with `nested: bypass`.

For your review, list who holds those two GitHub permissions alongside who can merge into your own default branch. Someone with an Owner role in the Claude organization can also pick another config repository or turn off the organization policy.